Only one kind of `Authorization` header leaves the TypeScript client for Claude Models on Google Cloud (Anthropic managed): a Google bearer token. Anthropic credentials that the base SDK would read are never consulted, so an environment that already has `ANTHROPIC_API_KEY`, `ANTHROPIC_AUTH_TOKEN` or profile config files does not authenticate these requests. This holds for `AnthropicGoogleCloud` in the `@anthropic-ai/google-cloud-sdk` package.